A 40% price reduction on Claude became available to government agencies under a deal Anthropic announced on October 27, 2026. Three products fell under the discount: the Claude API, Claude for Government, and Claude Enterprise. The deal behind the reduction was a new agreement between Anthropic and the General Services Administration, commonly abbreviated GSA.